The Usage Terms of the CoCounsel Legal connector for Claude bar two kinds of AI use of Thomson Reuters content. Users must not use it to train, fine-tune, or improve any AI or machine-learning model. They also must not use it as a knowledge base, index, embeddings store, or retrieval or inference source for any AI system, and retrieval-augmented generation is named as included. The restriction holds whether the use is direct or through any tool, agent, model, or interface, including a model context protocol (MCP) connection.